**Q: Any concrete example of Artemis catching things another security tool missed?**

Anthropic's case study on Artemis, a cybersecurity startup whose platform runs on Claude, gives one. A global financial services customer went from initial integration to over a hundred environment-specific detections within the first week. Environment-specific here means the detections were made for that customer's own environment rather than taken from generic rules. They covered credential access, lateral movement and persistence techniques, and the case study says the customer's previous tool had missed these entirely.